**Decision Guide: A Zoom Video SDK App Misbehaves on the Web**

The Zoom plugin for Claude carries a Video SDK troubleshooting reference that lists some issues as specific to the web and others under a general no-video heading. The questions below sort a browser problem into one of its entries. Every cause named is a possible cause according to that reference.

**Is there a SharedArrayBuffer error?** Headers may be missing. Add the COOP/COEP headers (Cross-Origin-Opener-Policy and Cross-Origin-Embedder-Policy).

**Does the trouble involve WebRTC?** The browser may be incompatible. Check browser support.

**Does the app work but perform badly?** There may be too many video streams. Two remedies are offered: reduce the number of participants, or reduce the resolution.

**Is the picture quality poor?** This symptom belongs to the no-video group and has a separate explanation, limited bandwidth. Check the network connection. Poor quality and poor performance can look alike, but the reference ties the first to the network and the second to the number of streams.

**Is the screen black?** Camera permission may have been denied, so request it.

**Does video fail to start at all?** Another application may be holding the camera. Close the other apps that are using it.

The first three questions cover the entries that the reference marks as web-specific. The last three come from its no-video table, which is part of a guide written for the Video SDK on all platforms.